**My `docs:pdf` skill comes from an MCP server and runs fine in an interactive Claude Code terminal. I figured it would carry over to a `claude -p` script or a GitHub Actions workflow. Am I right?**

No. MCP skills, meaning skills served by an MCP server under names like `docs:pdf`, aren't supported in `claude -p` sessions, in Claude Code GitHub Actions, or in the Agent SDK. A script, workflow, or agent built on any of those three can't depend on them.

To use the skill, stay in a supported setting: an interactive terminal session, the VS Code extension, a local Desktop app session, or a cloud session started at claude.ai/code or in the Desktop or mobile app.